Someone who wants structured lessons on using AI, developing with Claude or learning the Model Context Protocol (MCP) can find all three on one course site. Its offerings appear under five headings: "Start your journey" comes first, followed by "Learn the products", "Become AI fluent", "AI Fluency, for your world" and finally "Build with the API". That site is Claude Academy, and its course list is at academy.claude.com/courses.